**Any AWS managed policy for Claude Platform on AWS should let me request a rate limit increase, shouldn't it?**

Don't assume so. `AnthropicFullAccess` grants both actions that the **Request higher limits** form needs:

```text
aws-external-anthropic:ListAccountRateLimitIncreaseRequests
aws-external-anthropic:CreateAccountRateLimitIncreaseRequest
```

For any other policy, including the other AWS managed ones, open the policy document and confirm that each action is allowed by a statement with `"Resource": "*"`.

Check the resource as well as the action list. These two actions are account-scoped, so a statement written for workspace ARNs grants neither of them, even when it uses a `List*` or `Create*` wildcard that appears to match their names.